**We've had Zero Data Retention on the Claude API for a while, and now I see the phrase "Legacy ZDR." What does it describe, and how does it differ on monitoring?**

Legacy ZDR is Zero Data Retention that has real-time safeguards but no automated safety monitoring, the systems that search for misuse patterns across many requests. Under it, Anthropic doesn't keep prompts or responses once the API response has been returned, with an exception where storage is needed to comply with law or combat misuse.

Enterprise Frontier Safeguards (EFS, in beta) is also ZDR, but it does include automated safety monitoring. Those systems analyze data stored in your cloud account, and your team reviews the findings.